Six hundred production Amazon Aurora PostgreSQL databases are queried by Claude with no AI-caused incident to date, according to the executive quoted on the set-up. Access goes through read replicas and a proxy that checks each query's cost. In his words, the arrangement means the AI "can't drop tables, it can't delete, it can do nothing," and it "cannot shock our ecosystem." The speaker is Andrew Baker, Group CIO of the South African bank Capitec.